Tuesday's deploy rewords the assistant's tone guidance and renames a tool, while many Claude conversations from Monday remain open. To keep their preserved thinking valid, those conversations should not receive the update: each gets whatever it was sent in its most recent successful request, and only conversations started afterward use the revision. The fields at stake are `system` and `tools`. The rule yields for safety changes and for removing secrets, injected text or personal data that must be deleted, which apply to open conversations too.